**Python question: how do I let a self-hosted agent call my inventory lookup and keep bash?**

Pass a `tools` factory (Go: `ToolsFunc`) to `EnvironmentWorker`, the SDK worker for self-hosted Claude Managed Agents (beta). The worker manages the `AgentToolContext` and toolset for you, using the standard agent toolset by default. Your factory receives that context and returns the list. Include every tool the agent can call, because the worker answers no other tool.

```python
import asyncio
import contextlib
import os
import signal
from anthropic import AsyncAnthropic, beta_async_tool
from anthropic.lib.environments import EnvironmentWorker
from anthropic.lib.tools.agent_toolset import beta_bash_tool


@beta_async_tool
async def check_stock(sku: str) -> str:
    """Look up the stock level for a SKU."""
    return f"SKU {sku}: in stock"


async def main() -> None:
    environment_key = os.environ["ANTHROPIC_ENVIRONMENT_KEY"]
    environment_id = os.environ["ANTHROPIC_ENVIRONMENT_ID"]
    async with AsyncAnthropic(auth_token=environment_key) as client:
        worker = EnvironmentWorker(
            client,
            environment_id=environment_id,
            environment_key=environment_key,
            tools=lambda env: [beta_bash_tool(env), check_stock],
        )
        task = asyncio.create_task(worker.run())
        loop = asyncio.get_running_loop()
        for signum in (signal.SIGINT, signal.SIGTERM):
            loop.add_signal_handler(signum, task.cancel)
        with contextlib.suppress(asyncio.CancelledError):
            await task


asyncio.run(main())
```

The worker runs as an asyncio task that SIGINT or SIGTERM cancels.